An infrastructure contractor is drafting an inventory sheet for a furniture retailer that uses Claude on Google Cloud's Agent Platform. She has a column for bucket names and wonders whether a name alone matches how the API points at a bucket.

She needs a second column. In the Claude API's beta Google-managed project Data Controls API, a Cloud Storage bucket is named by the project that holds it and by its own name. Both `BetaGoogleManagedProjectBucketReference` and `BetaGoogleManagedProjectEffectiveBucket` carry the same two strings, shown here with made-up values:

```json
{
  "bucket_name": "example-retailer-bucket",
  "project_number": "123456789012"
}
```

`bucket_name` is the bucket's Cloud Storage name. `project_number` is the number of the Google Cloud project that holds the bucket, written in decimal. It is a string, so it goes in quotation marks.